A junior developer runs an automated review on his unfinished branch and is puzzled when it ends without any findings. His pull request is still marked as a draft, which explains it.

The first step of the `/code-review` command in Anthropic's code-review plugin (anthropics/claude-plugins-official) launches a haiku agent to decide whether a review should happen. The command stops if any one of four conditions is true: the pull request is closed, it is a draft, it needs no code review (such as an automated PR or a trivial change that is obviously correct), or Claude has already commented on it. The last condition is checked by looking for comments left by Claude:

```bash
gh pr view <PR> --comments
```

Authorship by Claude is not a reason to stop. The command notes that pull requests generated by Claude are still reviewed.